A hospital research librarian is writing a one-page guide for staff and has to explain how a biomedical connector for Claude divides up its data. For the Amass Connector, listed in the Claude marketplace, the answer is six collections that Amass calls "Cores." BioMedCore holds publications and conference abstracts. TrialCore holds clinical trials, and DrugCore holds drugs and molecules. RegulatoryCore covers FDA and EMA approvals, GeneCore covers human genes, and PatentCore covers life science patents. The librarian should flag one status in her guide: PatentCore is marked as Preview, while the other five Cores carry no such label. The Core names also appear inside the connector's tool names, as in `search_amass_trialcore_records`.